**Release status and data retention for threshold compaction**

*Is Claude's automatic, token-triggered compaction generally available? And I figured server-side summarizing would rule out zero data retention. True?*

Threshold compaction is still in beta and runs on select models only. On the Messages API, you send the `compact-2026-01-12` beta header to use it.

Your second assumption is mistaken: the feature is eligible for zero data retention (ZDR), with restrictions that apply to Covered Models. Although the API generates the summary on the server, compaction results are returned and round-tripped statelessly through the API response. You receive a `compaction` block and pass it back with your messages. This eligibility applies to `/v1/messages` with `context_management`. HIPAA is a separate matter, and threshold compaction is not eligible there.